# Troubleshooting: data that looks missing in a Claude for M365 collector

These entries apply to the Claude for M365 add-in when it exports OpenTelemetry spans to your organization's collector.

**A tool output ends in `…[truncated]`.** The add-in cuts prompt, reply, tool-input, and tool-output attributes at 4,000 characters each by default. The `otlp_attr_max_chars` configuration key takes a positive integer and changes that cap, clamped to between 256 and 32,000.

**Spans vanished after the cap was raised.** Many backends truncate or drop over-limit attributes at ingest, and a dropped span is gone from the audit trail entirely. Confirm that both the collector and the tracing backend accept the new size before increasing it.

**MCP connection counts on `agent.query` read 0, yet servers work.** The counts and the three `mcp.fetch_*` attributes are captured when the add-in finishes loading the connectors of the user's Claude account. They cover every MCP server connected or failed at that moment, including those from your deployment's configuration. A third-party platform connection, even one managed from the Enterprise Admin Console, loads no Claude account connectors, so 0 is expected there.

**An attached file is not in the turn's trace.** Its `file.upload` span is a separate root with a different trace ID, produced for each attachment on either sign-in path whenever the collector receives spans. Search by `session.id` and timestamp. The span also has `user.email` with a Claude account or Claude for Government sign-in.

**`organization.id` or `org.rate_limit_tier` is absent.** Both are "Claude sign-in only" attributes, sent just for Claude account or Claude for Government sign-ins. Members signing in through the Enterprise Admin Console receive only `user.email`, `user.bucket`, and `user.account_uuid` from that group. Claude for Government sign-ins never include `org.rate_limit_tier`.